A streaming client that wants to log which tools Claude found through on-demand discovery should watch for a specific event. The sequence begins with a `server_tool_use` block (id `srvtoolu_...`, named for example `tool_search_tool_regex`), continues with `input_json_delta` events holding input like `{"pattern":"weather"}`, and goes quiet during the search itself. The names then show up here:

```sse
event: content_block_start
data: {"type": "content_block_start", "index": 2, "content_block": {"type": "tool_search_tool_result", "tool_use_id": "srvtoolu_xyz789", "content": {"type": "tool_search_tool_search_result", "tool_references": [{"type": "tool_reference", "tool_name": "get_weather"}]}}}
```

Claude proceeds with the listed tools. In the Claude API's tool search tool, that list is `tool_references`, inside the `tool_search_tool_result` block.